Self copies in Claude Managed Agents (beta) are the subagents that a coordinator spawns when its roster, the list of agents it can delegate to, includes `{"type": "self"}`. Every copy runs with the coordinator's model, system prompt and tools, with one limit: a copy cannot delegate any further. The coordinator gives each one a self-contained sub-task and merges the reports that come back. A copy works in its own thread, a context-isolated event stream, while sharing the session's container and filesystem.

```python
"predefined_agents": [{"type": "self"}]  # Python SDK, inside multiagent["subagents"]
```